**Q: Quickest way to sanity-check a Claude Code mod's files without opening a session?**

Run `claude plugin validate` from your shell and pass it the directory that holds the mod:

```bash
claude plugin validate ./first-mod
```

This command checks what Claude Code reads from the mod's files. It catches two kinds of problem, a bad manifest and a module that Claude Code can't read, and it needs no session to do so. It's a sensible first step when a mod seems to do nothing, because Claude Code skips a failing module or hook and carries on with the session. If the files check out, look next for the line Claude Code writes naming your mod when it skips something.